`read-only` is a block type for `SELF_HOSTED_AGENT_PROXY_BLOCK_DANGEROUS_CLOUD_CALLS` on Claude Code's self-hosted Agent Proxy. On AWS, it blocks every call except S3 `GetObject`, `HeadObject`, `HeadBucket`, `ListObjects`, `ListObjectsV2`, and `GetBucketLocation` on a bucket's or access point's own host. On Google Cloud, it blocks every call except `GET` and `HEAD` reads and BigQuery queries and jobs. On its own, it allows Google Cloud `GET` calls that other types block, such as Secret Manager reads, so list it with the other types or set `all`.